**Q: Stuck at the end of the app creation form for signing in with Claude. Our credentials aren't ready yet. Can I still finish?**

Yes. For a confidential client, click **Continue** and then **Skip for now**. Client authentication is set up afterward, on the app's **Client authentication** tab. A public client sends no credential, so it finishes by clicking **Create**.

Once the app exists, copy the client ID from its page in the Claude Console. That ID is public. Next, open the **Appearance** tab, add your app's homepage, click **Save changes**, and then upload the logo. Signing in with Claude is in beta, so this behavior can change.